Model calls from self-hosted Claude Managed Agents can start failing after an upgrade from release 0.16.0 or earlier if a proxy modifies them on the way to the inference provider. One modification known to cause this is the proxy inserting its own `cache_control` into the request. Look at what the proxy between your server and the provider adds to each model call, and if `cache_control` is among the additions, disable that feature of the proxy.